**Design note: where a rule belongs in a Claude Code project**

A team using Claude Code has several places to express a rule, and they behave differently.

*Guidance.* `CLAUDE.md` informs Claude's decisions. Project conventions, build commands and file placement, the material of a new teammate's first briefing, fit here. Loading the file doesn't ensure each line is followed. An instruction open to several readings, two files pulling in different directions, or a file long enough to dilute attention to each rule will all reduce adherence. When `/context`, which shows what occupies the context window, confirms the file loaded and an instruction is still missed, the writing is the likely cause.

*Blocking.* Stopping an action is the job of permissions or hooks, not of `CLAUDE.md`. Designs should account for one weakness: a permission rule for Bash or PowerShell can miss a command that is written another way, which is why such a rule doesn't count as a security boundary.

*Scope.* Anything expressed as a setting is merged across scopes before it takes effect:

1. Managed settings, which apply first when present
2. Local
3. Project
4. User

Below the managed level, closer overrides broader. A project value replaces a user value, and a local value replaces both. A team default placed in project scope can therefore be overridden by a local setting.

*Overrides outside files.* Command-line flags and environment variables can set some settings too, forming a further override layer. A report that a setting has no effect most often traces to a different scope or an environment variable supplying another value.